Before her department adopts any new add-on for Claude, Hana, an IT administrator at a logistics firm, records in an internal catalogue which callable tools it brings. A mobile developer has asked for an AI helper for apps made with the SAP Mobile Development Kit (MDK), and Hana needs the exact tool names for her entry.

The plugin in question is the SAP MDK MCP Server. Its Claude marketplace listing shows four tools:

```
mdk-create
mdk-gen
mdk-manage
mdk-docs
```

All four names begin with the prefix `mdk-`, matching the kit's abbreviation. Hana copies the list into her catalogue as written, along with the listing's stated purpose for the plugin: AI-assisted development of MDK applications, covering the creation, validation, migration, and deployment of cross-platform mobile apps.